**Q: How do I tell a bad key from a missing permission or a wrong user when the Claude Enterprise member sign-out fails? My key was created for our parent organization, if that matters.**

It may matter. For the beta Admin API endpoint `POST /v1/organizations/users/{user_id}/sign_out`, the status code separates the cases:

- **401:** The key is missing, invalid, or deleted. You also get 401 when the key was created for a parent organization and isn't bound to one organization.
- **403:** The key lacks the `write:members` scope.
- **404:** Your organization has no member with that ID.

A `write:members` key works only in the organization where it was created, so each linked organization needs its own.